**How to Return a Tool Result to Claude in Python**

This procedure applies when a Python application calls Claude through the API with a tool named `get_current_datetime`, and Claude has responded with a tool use block, which is its request to run that function.

**1. Read the parameters and call the function.** The arguments Claude chose are in the block's `input` attribute. Here the block is at index 1 of the response content:

```python
tool_use_block = response.content[1]
input_params = tool_use_block.input
result = get_current_datetime(**input_params)
```

`input_params` is a dictionary, and the `**` operator spreads it into the keyword arguments the function expects.

**2. Make sure the output is a string.** The `content` field of a tool result holds the function's output converted to a string, such as "12:47:13".

**3. Append the result as a user message.** The tool result block goes inside a message whose role is `"user"`:

```python
messages.append({
    "role": "user",
    "content": [{
        "type": "tool_result",
        "tool_use_id": response.content[1].id,
        "content": result,
        "is_error": False
    }]
})
```

**4. Send the complete history.** The follow-up request must contain the entire conversation so far, including the user's question and Claude's tool use block, followed by the new tool result. Check that `messages` holds all of these before sending.

**5. Pass the tool schema again.** The schema is the tool definition from the first request. Claude probably won't call the tool a second time, but it needs the schema to understand the tool references that now appear in the conversation history.